**My principal wants me to run a staff session on AI. I've led professional development for years, but I'd rather not build this one from nothing. Does Anthropic offer materials?**

Claude Academy has a course for this job: "AI Fluency for pK-12 Train the Trainer," part of the Claude for K-12 collection. It prepares pK–12 educators to lead AI fluency training for their colleagues. You come away with a ready-to-run workshop kit, so the session doesn't have to be designed from scratch. The kit is grounded in the 4D Framework, the same framework behind the Claude Academy course "AI Fluency for pK–12 educators," and the course aims to stay true to educators' mission and values.